Getting from an ordinary written request to a scene that can be edited is the job of one Claude marketplace plugin. Its ingredients come partly from the user (clips, photos, Picsart Drive files, and text) and partly from its own built-in templates, looks, and transitions. The plugin that converts plain-language requests into editable scenes this way is Picsart Media Studio.